`pandadoc-renewal-radar`, a skill in the PandaDoc plugin for Claude, produces a digest of signed contracts that are approaching renewal or expiry. For each contract the digest gives the counterparty, the value and the number of days remaining. The Claude marketplace listing says the skill reads extracted renewal fields, among them the renewal action deadline, term lengths and renewal type.